**A picture sent where two numbers were wanted**

In an embroidery shop's design program, an agent nudges stitch points with the mouse. Whenever Claude asks where the pointer sits, the developer's handler falls back to capturing the whole screen, because it has no case for that request.

The request comes from `cursor_position`, a member tool of Claude's computer use toolset (`computer_toolset_20260801` on the Claude API). It takes no parameters:

```json
{
  "type": "tool_use",
  "id": "toolu_01Ekh3vqB6yTs2mNc4Rw8pLd",
  "name": "cursor_position",
  "toolset_name": "computer",
  "input": {}
}
```

The application answers with a short text result that gives the position, for example `X=512, Y=384`. Those numbers are screenshot pixels: the pixel space of the full-display screenshots the application returns, with the origin at the top left. If the shop scales its screenshots down, the reported position has to be in that smaller space.